People who have spent decades understanding a problem will be the ones to produce the next wave of AI products, according to the argument that one Code with Claude talk was billed as making. The billing paired that claim with the question of how deep domain knowledge combines with AI-native tooling. Jason Tangen of the University of Queensland gave the talk, named "What happens when domain experts can finally build".